**The mounted drive prompt and `rm` allow rules**

The mounted drive prompt is what Claude Code raises on macOS, Linux and WSL for a recursive `rm` or `/*` removal of a path like `/Volumes/USB/build`. An allow rule for `rm` doesn't bypass it. Claude Code handles the command as a critical-path removal, meaning a deletion of a protected directory, which results in a prompt or a denial depending on your permission mode. Approve the prompt to let the `rm` run, or turn the prompt off by starting Claude Code like this:

```bash
export CLAUDE_CODE_DISABLE_MOUNTED_DRIVE_RM_PROMPT=1
claude
```